A music-practice app scraps its experimental chord-coaching agent. The notes that prototype saved are useless, edit history included, and the developer wonders whether freezing the collection is the same as getting rid of it.

It isn't. In Claude Managed Agents, the collection is a memory store (beta), and archiving one merely makes it read-only and blocks attachment to new sessions. Deleting is the operation that removes it:

```
DELETE /v1/memory_stores/{memory_store_id}
```

This permanently deletes the store together with all of its memories and all of its versions, the immutable snapshots recorded at each change. The Python SDK method is `client.beta.memory_stores.delete()`, and the CLI command is `ant beta:memory-stores delete`. That reach goes further than deleting a single memory, which leaves the memory's versions in place. Any history worth keeping should be exported through the API before the store is deleted.